**First place to look after a failed end-to-end check**

A Messages API request or Managed Agent session pointed at `https://<route>.<your-tunnel-domain>/<path>` may fail to reach its MCP server through a Helm-installed tunnel. Diagnosis begins with the pod logs, and there are two streams to inspect because the proxy and cloudflared run as separate containers. For a release installed as `mcp-tunnel` in the `mcp-tunnel` namespace, those containers are named `mcp-proxy` and `cloudflared`. This applies to Claude Platform MCP tunnels (research preview) deployed with Anthropic's chart.

```bash
# proxy output
kubectl -n mcp-tunnel logs deploy/mcp-tunnel -c mcp-proxy
# cloudflared output
kubectl -n mcp-tunnel logs deploy/mcp-tunnel -c cloudflared
```